**The "Shared with me" tab after member removal in Claude Team and Enterprise**

The "Shared with me" tab shows a removed member's project to the particular people it was shared with. It applies when the member of a Claude Team or Enterprise organization had shared the project with specific users only and was then removed from the organization. The project appears in that tab for those specific users. Projects shared with the entire organization are listed under the "Team" tab instead.